Every Xero bill and invoice can look receipt-less during a month-end close simply because of a missing parameter. Calls to `get_bills` and `get_invoices` need `include_line_items=true`; otherwise the attachment indicator is left out of the response altogether. Anthropic's month-end-prep skill (Small Business plugin) points this out because Xero stores attachments on the bill or invoice, and the field that reveals them is `has_attachments`.